**Q: I ran `ant apply` from the repo root of anthropics/claude-quickstarts by mistake, so `claude-lock.json` ended up there instead of in my self-hosted sandbox demo folder. How do I repair that?**

A: Move `claude-lock.json` into the demo directory, because the demo scripts only read the lockfile beside them. Check its keys first, though: they must read `./agents/...`. If they do, the move is the fix.

If the keys carry a longer path, moving the file isn't enough. Archive those resources from the directory where the lockfile was created:

```sh
ant apply --prune
```

Then apply again from the demo directory, so the resources are created and their IDs recorded in a lockfile next to the scripts.